A grants officer at a charity, Hannah, once pasted a single tab into an AI tool and got a confident explanation that was wrong, because the key rates sat on a sheet the tool never saw. She now doubts any summary of her funding spreadsheet.

Claude for Excel addresses that failure through the order in which it works. It is a sidebar with access to the entire workbook, and when asked about that workbook it doesn't guess. It reads all the sheets first, and only then explains how they connect. Reading before answering prevents errors that come from incomplete context. In Claude Academy's HR headcount planning tutorial, Claude read all four sheets (Assumptions, Headcount, Compensation and Summary) before describing the model. Hannah can use Claude for Excel on any paid plan by asking how her tabs connect.